**`teardown.py` in the Sentry triage quickstart**

`teardown.py` stops the Sentry triage quickstart (`anthropics/claude-quickstarts`):

```bash
uv run python teardown.py
```

It archives the Claude Managed Agents deployment and everything in `claude-lock.json`, and the vault's credential goes with it. The script then removes the deployment ID from `.env` and deletes the lockfile. After that, `./agents/setup.sh` and `deploy.py` start from scratch. If teardown fails partway, fix the cause and run it again. Skipping the script leaves the schedule running.